**`scripts/check.py`**

`check.py` is the script that the CLAUDE.md of anthropics/financial-services says to run before committing:

```
python3 scripts/check.py
```

It lints every manifest. It verifies that all `system.file`, `skills.path` and `callable_agents.manifest` references resolve. It fails if any `agent-plugins/<slug>/skills/` copy has drifted from its source in `vertical-plugins/`. It also rejects non-ASCII bytes in a `.ps1` (PowerShell script) file that lacks a UTF-8 BOM, or byte order mark.